Rejected requests after a switch to Claude Sonnet 5.6 can originate outside your own code. Some frameworks and gateways adjust each request according to the model ID, and one that is unaware of `claude-sonnet-5-6` might pass along settings the model refuses. The remedy is a release of that framework or gateway that recognizes the new ID. Similarly, if your SDK has no constant for Claude Sonnet 5.6, upgrading to its latest version supplies it.